More than 30 seconds of remaining life is the condition for any OAuth access token written into an agent's sandbox for a Linked billing customer (Claude Platform OAuth, beta). The remaining time is measured against the token's `expires_at`, which is saved next to the token and the type `oauth_token`. All three values go into a JSON file named after the profile, inside the `credentials` folder of the config directory: `<config_dir>/credentials/<profile>.json`. This Python shows the content and the path:

```python
body = {"type": "oauth_token", "access_token": token, "expires_at": expires_at}
path = config_dir / "credentials" / f"{profile}.json"
```